**The Get Workspace Member endpoint in the Claude API**

Among the beta organization endpoints of the Claude API is Get Workspace Member, which retrieves one member of one Workspace. It uses the HTTP `GET` method on this route:

```
GET /v1/organizations/workspaces/{workspace_id}/members/{user_id}
```

The two names in braces are path parameters, values that are written directly into the URL. Both are strings. The first, `workspace_id`, is the ID of the Workspace being asked about. The second, `user_id`, is the ID of the User whose membership is wanted. The route reads from the broad to the specific: it names a Workspace, moves to the members of that Workspace, and then selects a single User among them.

Get Workspace Member returns a `BetaWorkspaceMember` object. Anthropic's example of a 200 response is a flat JSON object with four fields:

- `type`, which has the value `"workspace_member"` in the example
- `user_id`, which identifies the User
- `workspace_id`, which identifies the Workspace
- `workspace_role`, which gives the role that the User holds in that Workspace

Two of these fields carry the same names as the path parameters, so the response states which User and which Workspace it describes. A caller who already supplied both IDs in the URL gets the new information from `workspace_role`.

The endpoint fits a situation where a developer knows both a Workspace ID and a User ID and wants the membership record for that exact pair. Each call addresses one pair, because the URL holds one `workspace_id` and one `user_id`.